Kofi builds a trip-planning agent that saves notes between sessions. Lately the agent has more notes than he expected, and he would like a list of the ones being added, tied to their first versions.

The Claude Compliance API activity feed records `platform_memory_created` (a `PlatformMemoryCreated` object) when an agent memory document is created.

```
GET /v1/compliance/activities?activity_types[]=platform_memory_created
```

Three tagged IDs locate the document. `memory_id`, such as `"mem_01HX..."`, identifies the memory. `memory_store_id`, such as `"memstore_01HX..."`, identifies the memory store it belongs to. `memory_version_id`, such as `"memver_01HX..."`, identifies the memory version produced by this change and links the event to the version history. The first two are always present, while `memory_version_id` is optional and can be `null`. Kofi groups the results by `memory_store_id` to see which store is growing.